Surfacing new investment ideas is handled in two ways in the equity-research plugin of Anthropic's GitHub repository anthropics/financial-services: through quantitative screens or through thematic sweeps. Before running either, Claude is instructed to load the `idea-generation` skill. The slash command that gives Claude both instructions, loading the skill and running the screens or sweeps, is `/screen`, defined in `plugins/vertical-plugins/equity-research/commands/screen.md`.